A property-maintenance app lets its agent look up tenants' repair tickets through the company's own function, reach a scheduling system over MCP, and do tasks on the company's worker machines. Before moving model calls from the Claude API to `vertex`, the developer wonders how much of this tooling must be rebuilt.

In self-hosted Claude Managed Agents, three kinds of tools are available with every inference provider, the service that answers the server's model calls: custom tools, MCP tools, and the tools that your workers run. That covers `anthropic`, `bedrock`, `vertex`, `foundry` and `gateway`, so all three parts of this app remain available after the move.

The features to check are the provider-dependent ones. On `vertex`, for example, `web_fetch` and fast mode are unavailable. A custom tool or an MCP server is also the way to give agents web access where a web tool is missing.